**Which result error allows `output_file_too_large`**

The code `output_file_too_large` belongs to bash execution errors in Claude's beta Messages API. It is one of five allowed values there, the other four being `execution_time_exceeded`, `too_many_requests`, `unavailable` and `invalid_tool_input`. Those four also make up the full list for `code_execution_tool_result_error`, which lacks the fifth. The object whose `error_code` accepts all five, nested in a `bash_code_execution_tool_result` block, is `bash_code_execution_tool_result_error`.